Diagnose a stalled connector review by what you observe. This covers sign-up from your connector (beta), where Claude shows a **Continue with Claude** dialog box when people add your connector. If an open request was canceled, look to the OAuth app that your live server uses: a change to it started a review, and you ask again once that finishes. If you can't submit connectors in the Claude Console, consider the Console organization, where a data setting such as a customer-managed encryption key, HIPAA readiness or zero data retention means going to Anthropic support.